A developer adapting an authorization review workflow notices that providers, diagnoses and coverage policies each have a dedicated connector, while procedure billing codes have none. She asks where those get checked and which websites the assistant may visit.

For CPT/HCPCS procedure codes, the prior-auth skill in Anthropic's anthropics/healthcare repository leaves room for a custom MCP connector if one is available. Otherwise it uses the WebFetch tool on three allowed resources:

- Primary: the CMS Physician Fee Schedule, https://www.cms.gov/medicare/physician-fee-schedule/search
- Secondary: CMS NCCI Edits, https://www.cms.gov/medicare/coding-billing/national-correct-coding-initiative-ncci-edits
- Reference: the NUCC Provider Taxonomy, https://taxonomy.nucc.org/

The skill also sets a policy on browsing: "Only use WebSearch and WebFetch to official CMS/NUCC sites listed above." A general billing reference site outside that list is therefore off limits for this validation.